The Claude SMB Tour, Anthropic's series of free half-day workshops in cities including Chicago, Tulsa, Baltimore and Indianapolis, relied on local partners to bring in attendees. Every room on the tour was filled by one of these partners. Chambers of commerce, regional AI hubs and economic development organizations invited their members, as Lina Ochman, Anthropic's Head of U.S. SMB, recounted in her article of September 10, 2026.